The sensitive marking in Terraform affects one place only: plan output. In a configuration for the Anthropic Terraform provider (beta), a value marked as sensitive is hidden when a plan is displayed, but Terraform still writes it to state. State keeps everything you configure in plain text. Write-only arguments, such as `token_wo` on `anthropic_beta_vault_credential`, are the exception, because Terraform sends their values to the API and never stores them.